**Q: What do the cell colors mean in the tabular-review Google Sheet, and what's the Verified column for?**

Fill color shows each cell's state. In the Google Sheets spec for the tabular-review skill (corporate-legal plugin, Anthropic's claude-for-legal repository), `answered` cells keep the default fill, `unclear` or `needs_review` cells are light yellow, and `not_present` cells are light gray. The fills are applied in `batchUpdate` using `repeatCell` with `userEnteredFormat.backgroundColor`.

A `Verified` column follows each group in the `Review` grid. It is blank by default and offers a data validation dropdown, set via `setDataValidation`, with three choices:

```
✓ | ✗ | ?
```